# Checklist: before filing a connection problem with `/bug` in Claude Code

`/bug` is the Claude Code command for submitting a bug report. A connection complaint is easier to act on when it quotes the exact message seen, and several of those messages changed in June 2026.

1. **Let the automatic retry finish.** In 2.1.181 (June 17, 2026), API connection drops that occur mid-thinking started to retry on their own. Previously such a drop displayed "Connection closed while thinking".

2. **Copy the stall hint word for word.** From 2.1.185 (June 20, 2026) the hint read "Waiting for API response · will retry in …" and triggered after 20 seconds of silence. The earlier text was "No response from API · Retrying in …", with a 10-second trigger.

3. **For Remote Control, look at the footer.** Version 2.1.178 (June 15, 2026) introduced a persistent red "/rc failed" indicator for connection failures. If you see the "not yet enabled" error instead, note which of four causes it names: a gate, a check failure, stale entitlement or org policy.

4. **Rule out configuration.** Run `/doctor` or use `--debug`. The startup "setup issues" line under the logo can't be relied on for this, since 2.1.183 (June 19, 2026) removed it.

5. **Record the version.** Run `claude --version`.

6. **Write the description.** Since 2.1.178, `/bug` has required one before submitting. That release also ended the use of model-refusal text as the GitHub issue title.